**I assumed `EnvironmentWorker` would catch Ctrl-C and SIGTERM for me. I have one standalone worker and another embedded in a webhook server. What should each one do?**

`EnvironmentWorker`, the SDK worker for self-hosted Claude Managed Agents (beta), installs no signal handlers, so wiring up cancellation is your job. The right place for it differs between your two setups.

For the worker that runs as its own process, write a signal handler for SIGTERM and SIGINT and cancel the worker from it.

For the worker living inside the webhook server, cancel it from the server's own shutdown hook. The worker must not take over the signals that belong to the server.

Once canceled, either worker shuts down its running session before exiting. The `ant` CLI worker is the one that handles both signals without any setup.